`zoomSdk.promptAuthorize()` is the Zoom Apps SDK call used for re-authorization in the in-client OAuth example of the `zoom-apps-sdk` skill, part of the partner-built Zoom plugin in the anthropics/knowledge-work-plugins repository. In-client OAuth authorizes a user through a popup inside Zoom, with no browser redirect. The example intends `promptAuthorize()` for guest mode users who need to upgrade their authorization, and its code comment says to use it when a user needs to grant additional permissions. The call is awaited and is shown with no arguments; `zoomSdk` is imported from `@zoom/appssdk`.

```javascript
// Use when user needs to grant additional permissions
await zoomSdk.promptAuthorize();
```